"Is it too hot to take Biscuit out?" a pet owner asks a dog-walking app. The developer gave Claude Opus 5.6 a weather function and now needs a dependable way to tell a request for data from a finished answer.

The Messages API response says so in `stop_reason`. A value of `tool_use` means that Claude is calling a client tool, a function that your own code runs. The assistant `content` then includes one or more `tool_use` blocks:

```json
{
  "role": "assistant",
  "content": [
    {
      "type": "tool_use",
      "id": "toolu_01A09q90qw90lq917835lq9",
      "name": "get_weather",
      "input": { "location": "San Francisco, CA" }
    }
  ]
}
```

Each block has three parts to read. `id` uniquely identifies this particular block, `name` tells the app which tool is being used, and `input` is an object with the values passed to it. Because several blocks can appear, the app loops over `content` instead of reading only the first item.